**Listing federation issuers from a shell**

From a terminal, one curl command retrieves an organization's federation issuers from the Claude API. Put an `org:admin` OAuth access token, not an Admin API key, in the variable used for the bearer credential, then run:

```bash
curl https://api.anthropic.com/v1/organizations/federation_issuers \
    -H 'anthropic-version: 2026-10-21' \
    -H "Authorization: Bearer $ANTHROPIC_API_KEY"
```

The `anthropic-version` header shown here is optional. The command calls the endpoint named List Federation Issuers, whose method is GET.